Claude Fable 5's biggest change, according to Silas Alberti, SVP of Research at Cognition, was its horizon, meaning how long it could be self-sufficient. On some tasks he told the model before bed to keep working and not stop until he woke up. In the morning he found it had been "working for eight hours straight and actually making real progress," which he had not seen before. Alberti placed the jump in a small class of true step changes that come roughly once a year.